**Getting an uninitialized constant for `Anthropic::Errors::EnforcedSpendLimitReachedError`. Isn't every Claude API error in that Ruby module?**

The status classes are, but a class can be named under another module. Each error code (a value naming one specific cause of an error) has its own class, and this one is `Anthropic::EnforcedSpendLimitReachedError`, outside `Anthropic::Errors`.

Inside `Anthropic::Errors`, the Ruby SDK maps 400 to `BadRequestError`, 401 to `AuthenticationError`, 403 to `PermissionDeniedError`, 404 to `NotFoundError`, 409 to `ConflictError`, 413 to `ContentTooLargeError`, 422 to `UnprocessableEntityError`, 429 to `RateLimitError`, 504 to `GatewayTimeoutError`, and 529 to `OverloadedError`. `InternalServerError` covers every 5xx.

```ruby
begin
  # Messages API call
rescue Anthropic::EnforcedSpendLimitReachedError
  # spend cap reached
rescue Anthropic::Errors::RateLimitError
  # other 429s
end
```

The narrower class comes first because `RateLimitError` also catches it.